**Deciding what to do in a YouTube upload's first hours or days**

Wait, inspect packaging, or reassess: these are the three options that the vidIQ plugin in the Claude plugin marketplace weighs for a newly published YouTube video in its first hours or days. The recommendation comes from measuring the upload against how its channel performs at the same publication age. This assessment is the job of `vidiq-new-upload-review`.